**From trained components to prompts: knowledge graph construction with Claude**

A knowledge graph represents entities as nodes and typed relations as edges. Getting one out of plain text has classically taken a chain of specialized components. Named-entity recognition (NER) tags spans of text with labels such as PERSON, ORG and LOC. Relation extraction then takes pairs of tagged spans and classifies each pair into a relation type. Both steps traditionally require labeled training data for every domain. A third component, a set of entity-resolution heuristics, decides which mentions name the same thing. A team had to train the first two, write the third, and maintain all of them as its data changed.

The Claude Cookbook guide "Knowledge graph construction with Claude" turns each of these stages into a prompt. NER and relation extraction are merged into a single Claude call per document, which needs no training data. What makes the merge workable is structured outputs: in the Anthropic Python SDK, the desired shape is written as a Pydantic model and handed to `client.messages.parse()`, and the reply arrives as a typed object guaranteed to validate against that schema.

The pipeline has four stages:

1. **Extraction.** Structured outputs produce typed entities and triples, which are facts in subject–predicate–object form.
2. **Entity resolution.** Claude collapses surface-form variants (different written names for one entity) into canonical nodes, taking the place of brittle string-similarity heuristics.
3. **Assembly.** The nodes and edges are put together as an in-memory graph.
4. **Querying.** A multi-hop question is answered by serializing a subgraph and sending it back to Claude.